# Scenario: a first visit to the Authorization servers form in Claude Tag

Priya maintains her company's OAuth 2.0 authorization server, which issues the tokens for the company's APIs. She wants Claude Tag to call those APIs and asks Tomas, an admin, to help.

Tomas first confirms the type of connection. Because Priya's team runs the server that issues tokens for its own APIs, the connection labeled **Authorization server** is correct. Had she planned for her service to verify Claude's identity token on each request, he would have connected a gateway. A vendor API that supplies a private key for signing assertions, as Salesforce does, would have called for the OAuth 2.0 JWT bearer credential type.

Priya holds no admin role, so she can't make the connection herself. It takes an organization Owner or an admin with full Claude Tag management permission, and Tomas has the latter. He opens **Federated agent access** under **Claude Tag** in the admin settings sidebar, goes to **Authorization servers**, and clicks **Connect an authorization server**.

He enters Priya's address in **Token endpoint** and asks whether her server requires the token endpoint URL as the audience. It doesn't, so he types its issuer identifier into **Issuer URL**. A yes would have meant leaving that field empty.

The card **Set your authorization server to accept these values** holds what Priya needs. Tomas copies the **Issuer**, **JWKS URL**, **Audience**, and **Subject prefix** rows and sends them to her.

Then he clicks **Cancel**, which surprises Priya. Tomas explains that this visit was only for collecting values. The endpoint gets registered after her server has been configured to accept them.